**How do some startups get new engineers set up on day one with Claude Code?**

Emergent offers one example in Anthropic's "The Claude Code guide for startups," written by Michael Segner and dated August 20, 2026. Mukund Jha, Emergent's co-founder and CEO, said that "on day one, a new hire bootstraps their entire dev setup by pointing Claude at the right markdown file." The file also gets maintained along the way. In his words, "If Claude hits anything broken or out of date during onboarding, it updates that file." The guide gives this as an example of how many of its featured startups speed up onboarding into their agentic coding processes, and it says their engineers need quick onboarding because the teams ship fast.